An existing Anthropic commitment can go toward Claude usage on Niteshift's cloud agent platform, and paying as you go is the other option. Two limits apply: some credits can't be used, and a Niteshift subscription, if one is charged, is billed separately from the usage. These are the terms of linked billing, a beta feature in Niteshift for Claude Platform organizations that Anthropic bills directly.